**`artifacts_created_count` for Claude Code and Cowork**

`artifacts_created_count` appears in both `claude_code_metrics.core_metrics` and `cowork_metrics` in the response of `GET /v1/organizations/analytics/users` (Claude Enterprise plan, `read:analytics` scope). It reports artifacts created in Claude Code sessions and Cowork sessions respectively. An artifact counts once, on the day a session first saves it, which makes the value exact in date-range mode (enabled by `starting_date`). Counting starts on 2026-08-17, and the field is 0 on earlier days.